The customer-owned storage option in Enterprise Frontier Safeguards (EFS), which is in beta, keeps workspace data in a bucket in your own cloud account. Anthropic doesn't charge for it. That does not make it free to run, because your cloud provider bills you for storage, reads, writes, and key operations, plus any network transfer that applies. Those amounts appear on your cloud bill rather than on an Anthropic invoice.